**Q: I'm new to the claude-tag-data-viz graphing skill. Once the plot is drawn, which chartkit calls add the title and write the image files?**

Two chartkit functions in the graphing skill, part of Anthropic's claude-tag-data-viz plugin, handle that. `finish(ax, title, subtitle, source)` applies the typographic frame: a bold, left-aligned title, a muted subtitle, and a small caption for the data's provenance. `save(fig, stem, formats, dpi)` writes `stem.png`, `stem.svg`, or both, and returns the paths. With chartkit imported as `ck`:

```python
ck.finish(ax, title="What the chart shows", subtitle="scope or time range",
          source="source: where the data came from, date")
print(ck.save(fig, "out/report", formats=("png", "svg")))
```

Here the stem is `out/report`, and the returned paths are printed.